Warehouse staff run a small Ruby command that takes a stock report piped in from another program and uploads it to the Claude API. The script hands standard input straight to the upload call. It works, but a single dropped connection makes the upload fail with no second attempt.

The Anthropic Ruby SDK retries connection errors up to two times by default, with an exception that applies here. A raw `IO` descriptor is accepted as a file upload, and passing one disables retries. The library can't determine whether the descriptor is a file or a pipe, and a pipe cannot be rewound.

To avoid the exception, pass something other than the raw descriptor, such as the contents:

```ruby
anthropic = Anthropic::Client.new

# Raw IO, retries disabled:
# anthropic.files.upload(file: $stdin)

file_metadata = anthropic.files.upload(file: $stdin.read)
puts(file_metadata.id)
```

For a large file on disk, a `Pathname` avoids paging it into memory.